**Worked problem: picking a `timeout` for three evals**

In `/claude-api hillclimb`, each round launches the eval command as a single `Bash` call with `run_in_background: true` and a `timeout` in milliseconds. The value should cover the whole run and is normally at most 7200000 ms, which is two hours. Consider three evals.

**Eval A usually takes 45 minutes.** Leaving `timeout` out is a mistake here, because a background command with no `timeout` may be stopped after 30 minutes. A value of 3600000 ms (one hour) covers the run.

**Eval B needs about three hours.** The normal ceiling is shorter than the run. Set 7200000 ms, and when the runner is stopped at that limit, launch the same command again. Resume is idempotent at (case, rep), meaning each pair of an eval case and a repetition, so the second launch picks up where the first one stopped. The same relaunch repairs a round whose `vN/results.jsonl` ended up with too few rows.

**Eval C is invoked from a one-shot headless `-p` run.** The background pattern does not apply. When a `-p` run ends, its background work is stopped, so this eval runs in the foreground. If the same eval were driven from an SDK session that stays open, it would go to the background like A and B, even though that session is headless too.

**Watching the clock.** While A or B is running, the eval scaffold's runner reports at 30-second intervals in this format:

```
k/N done ... ~Ns left
```

The line shows how much is finished and estimates the seconds remaining. A copy lands in `vN/progress.txt`, the round's progress file.